**Runtime and TypeScript setup of the Claude Code base action**

One runtime serves both the development and the execution of the base action in Anthropic's anthropics/claude-code-action repository, and that runtime is Bun. The project's TypeScript configuration is strict and includes settings specific to Bun. Day-to-day commands reflect the choice: the build and type check runs as `bun run typecheck`, dependencies come in with `bun install`, and tests run with `bun test`.